`create` takes two inputs besides its command name: `path`, the location of the new file, and `file_text`, the text to store in it. It belongs to the Claude API memory tool, where Claude requests file operations under `/memories` and your application carries them out.

```json
{
  "command": "create",
  "path": "/memories/notes.txt",
  "file_text": "Meeting notes:\n- Discussed project timeline\n"
}
```

Once the file is written, the recommended result text is `File created successfully at: {path}`. For the request above, that becomes `File created successfully at: /memories/notes.txt`. Other wording is allowed when your application requires it.